Transcripts of agent runs need approved storage, a policy stating who may view them and for how long they are retained, and hosting for the system that holds them. Anthropic puts all three in the first week's requests, usually directed to compliance and platform teams. Delays can come from settling how sensitive the transcripts are and from obtaining approval to deploy. "Don't let infrastructure slow down your agent build" lists this as the observability platform request.